**I thought the Claude Managed Agents session list only paged forward, so I've been storing old cursors to build a Back button. Is that still necessary?**

Not since June 30, 2026, when listing sessions gained backward pagination. The response from `GET /v1/sessions` now includes two cursors: `next_page` and `prev_page`. To step back, take the `prev_page` value from the response you're currently showing and send it as the `page` parameter on your next `GET /v1/sessions` call. You get the previous page in return. Note the names: `prev_page` is what the API returns, while the parameter you send is `page`.